Settings held at the organization level in Claude Enterprise can sit apart from seat types, and two identity settings show this during the move from Standard and Premium seats to the usage-based Claude Enterprise seat. The organization itself persists with the same UUID, and no new org is created. Its SSO configuration and its domain verification, both org-level settings, come through the seat type rename with no effect on them at all.